`event.content_block.type` tells streaming code what kind of block has just begun in a Claude API response. It is read from a `content_block_start` event, which arrives at the start of each block, and it holds values such as `thinking` for the reasoning summary or `text` for the answer. Printing it gives each part a heading. In the Anthropic Python SDK, for a request with `display` set to `"summarized"`:

```python
for event in stream:
    if event.type == "content_block_start":
        print(f"\n[{event.content_block.type}]")
```

Output shows `[thinking]` and later `[text]`, or begins at `[text]` when Claude skips thinking.